**Q: If I leave the authorization settings on a new federation rule untouched, what do my workloads end up with?**

They get a one-hour token with the same access as a workspace API key. A federation rule in Workload Identity Federation has two authorization settings for the Anthropic access token it mints:

| Setting | Default | Notes |
|---|---|---|
| `scope` | `workspace:developer` | The OAuth scope; this default equals a workspace API key's access |
| `token_lifetime_seconds` | 3,600 | Accepts 60 to 86,400 |

The lifetime can therefore run from one minute to 24 hours. Be aware that the default scope does not apply everywhere: some products lock the scope when the rule is created from their own flow, as the MCP tunnels create-tunnel modal does with `workspace:manage_tunnels`.